Sending an email, answering one, forwarding one, listing what is in the inbox and updating a message are the five message operations an AI agent can perform from Claude. Each has a tool of its own: `send_message`, `reply_to_message`, `forward_message`, `list_messages` and `update_message`, in that order. They are part of AgentMail, the Claude marketplace connector that provides agents with email inboxes.